**Claude in Slack says our repository returned a 403. I've granted it to the channel and tried a brand-new thread. I thought the grant in Claude was all that mattered?**

The grant is only one layer. The GitHub App's repository selection sits upstream of the grant in Claude Tag, so the app installation has to cover the repository too. When Claude reports that a repository isn't available, isn't configured, or returned a 403, check the installation.

Go to `claude.ai/admin-settings/source-control` and find the organization that owns the repository in the **GitHub** section. It should show **Connected**. A **Needs permissions** status means the install awaits a GitHub organization owner's approval, and an unlisted organization means the app has to be installed. GitHub Enterprise Server repositories are different: confirm the GHE host is registered.